**Q: I came across something called BrightHire in the Claude marketplace. What is it for?**

BrightHire is listed in the Claude marketplace at claude.com/marketplace/plugins/brighthire, where an "Add to Claude" option lets you add it to Claude. The listing sums up its purpose in one line: "Search, summarize and analyze hiring data." The hiring data in question is material from the interview process and from open roles. As the listing describes it, BrightHire retrieves and analyzes items such as scheduled interview context, post-interview summaries, interviewer scorecards, structured interview guides and job descriptions for open positions.